Every Messages API request that uses a remote Model Context Protocol (MCP) server answers two questions. First, where is the server and how does the request authenticate? Second, which tools should be on, and with what configuration? In Claude Platform's beta MCP connector, the first answer is a server definition in `mcp_servers`, and the second is an MCP toolset in `tools`. Both are sent on each request.

```json
{
  "mcp_servers": [
    {
      "type": "url",
      "url": "https://example-server.modelcontextprotocol.io/sse",
      "name": "example-mcp"
    }
  ],
  "tools": [{"type": "mcp_toolset", "mcp_server_name": "example-mcp"}]
}
```